**Onboarding memo: first week on the contract summarization project**

Our service uses Claude to summarize vendor contracts. This memo lists what to read and describes your first assignment.

**Reading from the Claude Cookbook**

- The summarization recipe, at https://platform.claude.com/cookbook/capabilities-summarization-guide, shows contract summarization with Claude as fully implemented code. One of its sections has a code-based example of summary indexed documents, a retrieval method in which Claude summarizes each document and then ranks the summaries against a query.
- The Citations recipe, at https://platform.claude.com/cookbook/misc-using-citations, is the one to open for guidance on keeping information accurate and explainable.

**Where we are heading**

We are preparing to fine-tune Claude, meaning to train it on our own dataset so that it adapts to our contracts. Only Amazon Bedrock currently provides this. The process runs through four stages in order: identify errors, curate a dataset, perform fine-tuning, and improve iteratively.

**Your assignment: the first stage**

Go through recent summaries next to their contracts and collect every instance where Claude's summary is inadequate. Three kinds of failure to watch for are:

- a critical legal detail that the summary leaves out, such as a liability cap stated in the contract;
- a misunderstanding of context, such as an exception reported as the general rule;
- legal terminology that is inappropriate for the document.

These categories are examples, so log other shortcomings as well. Keep the original contract with each entry, because the next stage pairs it with a corrected summary.